**When exactly does Managed Agents validate an agent's geo pin? Only on create?**

It validates at three points, so creation is not the end of it. In Claude Managed Agents (beta), the pin is the `inference_geo` value (`"us"` or `"global"`) in the agent's `model` object. The API compares that value with the workspace's `allowed_inference_geos` list:

1. At the moment you set the pin.
2. Whenever you create a session from that agent.
3. On each turn of such a session.

Because the comparison repeats on every turn, passing it once doesn't carry forward. If the workspace list later stops allowing the pinned geo, session creation from that agent is blocked and running sessions refuse more turns.